**Routing an incoming webhook to the EFS handler**

A router that inspects the outer `type` of a Claude Platform webhook about Enterprise Frontier Safeguards (EFS) status finds just `"event"`, which doesn't identify what happened. The payload has a second `type`, nested one level down:

```json
{
  "type": "event",
  "id": "whe_8c1d3e7a2f9b4d6e0a5c7f1b3d9e2a4c",
  "created_at": "2026-11-20T17:02:41Z",
  "data": {
    "type": "user_profile.program_status_updated",
    "user_profile_id": "uprof_011CZkZCu8hGbp5mYRQgUmz9",
    "id": "uprof_011CZkZCu8hGbp5mYRQgUmz9",
    "organization_id": "org_011CZkZBj9RsYd3wNcHvKq6t"
  }
}
```

In this example, `data.id` repeats the customer's user profile ID. To recognize a possible EFS status change, the router compares `data.type` with `user_profile.program_status_updated`.